Pre-built Agent Skills on claude.ai are Anthropic's Skills for PowerPoint, Excel, Word and PDF tasks. They are active when you create documents, and Claude uses them with no setup required. claude.ai is not limited to these, as it also supports custom Skills, which are packages of instructions and resources that you write and upload yourself.